# Questions about what sits around Code Review for Claude Code

Code Review for Claude Code is the feature that analyzes GitHub pull requests and posts findings as inline comments ranked by severity. It is offered on Team and Enterprise plans, excluding organizations with zero data retention enabled. These questions cover permissions and neighboring tools.

**We use custom roles on our Enterprise plan. Can Code Review be one of a role's capabilities?**
No. At this time, Code Review can't be added to a custom role. Owners and Primary Owners are the people who can enable it for the organization and select which repositories to include.

**Can I get a review before my changes leave my machine?**
Yes, through a plugin. The Claude Code plugin marketplace includes a code-review plugin for on-demand reviews that run locally ahead of a push. Code Review itself acts on pull requests: it triggers when a PR opens, on every push, or when someone requests it manually, and it doesn't run on draft PRs.

**Our team wants automation that Code Review doesn't provide. Where does that go?**
Run Claude in your own GitHub Actions workflows, which is the route for custom automation beyond Code Review. If the goal is only to change what reviews flag, guidance files may be enough: Code Review reads your CLAUDE.md files and a REVIEW.md file at the repository root, both additive to its default correctness checks.

**How do I choose among the three?**
Pick the code-review plugin for a local check before pushing, Code Review for comments on pull requests, and GitHub Actions for workflows that your team defines.